`max_tokens` in the `params` of a Claude API Message Batch request limits each call to the requested model. A request that uses server tools can call the model more than once, and the limit applies separately to every call. For that reason, `usage.output_tokens` can be higher than the `max_tokens` value sent to the beta `POST /v1/messages/batches` endpoint.